**A request refused because of its origin**

Picture a server on a new network calling the Claude Messages API and getting back a 403 `permission_error`. If the message says `Your IP address isn't in this organization's allowed range.`, the request was refused because of where it came from: its address is outside the IP ranges that the organization permits. Requests to any covered endpoint from such an address are rejected. The cause is IP allowlisting, a beta security feature for Claude organizations.